**Claude said "I'll let you know when the render finishes," and then my program just quit. Did the model give up on the job?**

No, your loop stopped too early. With async tools on the Claude API, a custom tool call that you answered with `"status": "running"` can still be in progress when Claude ends its turn. The response has a `stop_reason` of `end_turn` and no tool call. Claude does this, for example, to report on one call while another runs or to answer the user. It's a normal part of the conversation and doesn't mean that the work is over.

A tool loop that exits there never sends the call's result. Change the exit condition so that the loop keeps going until no call is running.